Tomas maintains one set of permit-review instructions for Claude, packaged as a skill, and wants to add just that one item for his county's staff. His upload is rejected, although a similar one went through in late November.

Claude for Government release 2026.11.24.1 added skill uploads to the **Plugins** card: an administrator can add one skill from a `.skill` file or from a zip of the skill's folder. A breaking change in release 2026.12.02.1 made the card refuse more files in a skill added on its own. It refuses files with more kinds of invisible text, and files with a carriage return that has no line feed after it, as in old Mac line endings. Skills already added stayed as they were, so his earlier upload is unaffected. Tomas checks the new files for invisible text and lone carriage returns, removes them, and uploads again.